About two minutes a week is enough to get a team sharing how it uses Claude Code, without scheduling a meeting or making slides. Someone asks "What did Claude help you with this week?" every Friday, and a screenshot or a brief description counts as a full reply. Nothing has to be prepared in advance. In the Claude Code champion kit, this recurring Friday post is called the weekly show-and-tell thread.